**So a Claude user profile webhook event only gives me IDs. How is my handler supposed to find out what actually changed?**

Retrieve the profile, using the event's `data.id` as the profile ID:

```
GET /v1/user_profiles/{id}
```

The SDKs and the CLI have equivalents:

| Language or tool | Call |
| --- | --- |
| Python | `client.user_profiles.retrieve()` |
| TypeScript | `client.userProfiles.retrieve()` |
| Go | `client.UserProfiles.Get()` |
| CLI | `ant user-profiles retrieve` |

The profile's `enforcement_actions` list shows its open restrictions and bans. A `404` response means the profile was deleted, so your handler should cover that case. User profile events are part of organization webhooks, a Claude API beta (header `webhooks-2026-10-07`). You can build this handler, but delivery isn't live and Anthropic doesn't send these events.